**Maintenance plan: taking every server down, with a backup as the fallback**

This plan covers scheduled deployments, which run agents at set times, during planned downtime of a self-hosted Claude Managed Agents installation (available by request through your Anthropic account team).

**1. Pick the window with missed runs in mind.** The server doesn't replay everything it missed. After all servers have been down, only the latest missed run of a schedule starts, and only when it is less than an hour late. A daily job due at 01:00 still starts if service returns at 01:40, and it is skipped if service returns at 02:15.

**2. Record which deployments were paused or archived since the backup.** Restoring a backup undoes pauses and archives made after it was taken. A deployment archived on Wednesday comes back if you restore Monday's backup, and its schedule can restart.

**3. If you restore, pause first.** Pause the restored schedules before you start a server.

**4. Line up the creators.** An administrator can read, pause, or archive anyone's deployment. Unpausing, updating, and running manually belong to the creator alone. Each schedule that you pause needs its creator to unpause it, and a skipped job that must still happen needs its creator to run it manually. Tell these people the window in advance.

**5. Report what was skipped.** Once the servers are up, search the server's log for `skipped a deployment's scheduled runs` and pass the results to the creators.